The Claude Team plan for scientists has two seat types: Standard seats are free, and Premium seats are $15 per month. Anthropic describes this as promotional pricing for verified research groups, available for 12 months from when a group signs up. It is offered to a limited number of groups and is not guaranteed. Final pricing is confirmed after verification at sign up.